Kwame drafted a Claude Code policy for his newsroom's developers and left the list of approved MCP servers as empty brackets, planning to fill it in later. Users then reported that the servers they had configured no longer loaded.

For `allowedMcpServers`, an empty array and a missing key mean different things:

- Unset, which is the default, blocks no servers.
- An empty array allows no servers.
- A populated list allows only the servers that match an entry.

In the second and third cases, servers that skip the allowlist check still load, for example those provided through the `managedMcpServers` managed setting. Kwame's placeholder was this:

```json
{
  "allowedMcpServers": []
}
```

To impose no allowlist for now, he removes the key. To approve particular servers, he fills the array with `serverUrl` or `serverCommand` entries.